Could a routing error hand your organization's Model Context Protocol (MCP) request to some other customer's proxy? For an MCP tunnel in Claude Enterprise, it can't. The hop from Anthropic to your proxy, which carries the requests and the credentials in them, is guarded against this kind of misdelivery. The layer responsible is the tunnel's TLS session, the encryption that runs from Anthropic to your proxy.